A used bookshop wants a short blurb for every title in a donated collection. The current script loops over the list and calls `client.messages.create()` once per book, and the owner would prefer to hand the whole lot over together.

Message Batches fit this job. In the Anthropic TypeScript SDK, `client.messages.batches.create()` takes a `requests` array. Every object in it has a `custom_id`, an identifier for that request, and a `params` object with exactly the same fields as a standard Messages API call. The script's existing request bodies move over unchanged.

```typescript
const batch = await client.messages.batches.create({
  requests: [
    {
      custom_id: "my-first-request",
      params: {
        model: "claude-opus-5-6",
        max_tokens: 1024,
        messages: [{ role: "user", content: "Write a blurb for a sailing memoir" }]
      }
    },
    {
      custom_id: "my-second-request",
      params: {
        model: "claude-opus-5-6",
        max_tokens: 1024,
        messages: [{ role: "user", content: "Write a blurb for a bread cookbook" }]
      }
    }
  ]
});
```